Capturing a whole Claude Managed Agents turn in Go depends on which of two calls runs first. Send the user message and subscribe later, and anything the session emitted in between is absent from the server-sent events (SSE) stream, which carries only what happens once it is open. Reverse that order: with the Anthropic Go SDK's beta namespace, `Send` comes second and `StreamEvents` comes first.

```go
// 1. listen
stream := client.Beta.Sessions.Events.StreamEvents(ctx, session.ID, anthropic.BetaSessionEventStreamParams{})
defer stream.Close()
// 2. speak (message is an anthropic.BetaSessionEventSendParams)
_, err := client.Beta.Sessions.Events.Send(ctx, session.ID, message)
```